Anyone expecting a single string back from the Claude API in Go has one more step to write, since the SDK delivers the reply block by block. Each block's type must be determined before its text can be printed. The loop below visits `response.Content`, where `response` came from `client.Messages.New`, and prints `variant.Text` for text blocks. Identifying them relies on `block.AsAny()` and the `anthropic.TextBlock` case.

```go
for _, block := range response.Content {
    switch variant := block.AsAny().(type) {
    case anthropic.TextBlock:
        fmt.Println(variant.Text)
    }
}
```